# Worked Example: Onboarding a Team With No Documents

An in-house lawyer starts the setup interview of the AI Governance plugin from Anthropic's claude-for-legal repository:

```
/ai-governance-legal:cold-start-interview
```

The `cold-start-interview` skill directs Claude to learn the team's practice and write it to `~/.claude/plugins/config/claude-for-legal/ai-governance-legal/CLAUDE.md`, the practice profile the plugin's other skills rely on. The steps below follow what the skill instructs at three points in the conversation.

**"Are you a builder or a deployer?"** The lawyer answers, "Both." Because the plugin's skills behave differently for companies that build AI products and companies that deploy AI tools, the skill does not let the question close there. Claude is to get specific about which of the two sides creates the larger governance obligation right now.

**"Can you share your AI policy or a prior impact assessment?"** The lawyer says, "I have nothing." The skill tells Claude to continue down this path rather than skip it, on the grounds that some of the best-run teams haven't documented anything yet and the interview still has value. The condition is transparency: the practice profile must show which sections rest on stated positions and which on reviewed documents.

**"Which use cases have you approved or rejected?"** None formally, the lawyer says, though the team has preferences. The use case registry is the list that the triage skill checks proposals against, and Claude is told not to fill it with generic positions. Since no use case has been formally approved or rejected, Claude is to place this marker in the plugin config:

```
[POSITIONS FROM INTERVIEW — these reflect stated preferences, not formally reviewed policy. Treat as starting points.]
```